`BetaManagedAgentsAutoPolicy` is the Anthropic Java SDK class for the auto permission policy in Claude Managed Agents (beta). To make it the default for the agent toolset, build it with no fields set, pass it to `.permissionPolicy(...)` on a `BetaManagedAgentsAgentToolsetDefaultConfigParams` builder, and hand that object to `.defaultConfig(...)` on the `BetaManagedAgentsAgentToolset20260401Params` builder.

```java
var toolset = BetaManagedAgentsAgentToolset20260401Params.builder()
    .defaultConfig(BetaManagedAgentsAgentToolsetDefaultConfigParams.builder()
        .permissionPolicy(BetaManagedAgentsAutoPolicy.builder().build())
        .build())
    .build();
```